An administrator can declare which kind of inference credential Claude Desktop uses. When the setting launched on 2026-05-21 in v1.8555.0, the listed choices were `vendor-profile`, `interactive`, `helper-script` and `static`. A JSON configuration records the choice in the `kind` field of `inference.credential`, for example:

```json
{
  "inference": {
    "credential": {
      "kind": "helper-script"
    }
  }
}
```

Deployments managed through a plist or the registry set the enum MDM key `inferenceCredentialKind` to the same value.